`claude plugin configure` in Claude Code (v2.1.285 or later) takes only a plugin's full `name@marketplace` id, written as `claude plugin list` shows it. A bare `name` such as `formatter` isn't accepted. If no loaded plugin has the id you passed, the command prints `No installed plugin has the id "<plugin>".` and exits `1`. A correct call looks like this:

```bash
claude plugin configure formatter@my-marketplace
```